Every action in the `aws-external-anthropic` namespace is covered by the grant `aws-external-anthropic:*`, and on Claude Platform on AWS the managed IAM policy containing that grant is `AnthropicFullAccess`. A much shorter grant consists of `Get*`, `List*` and `CallWithBearerToken`, which lets a principal read resources and authenticate with an API key but not run inference. That combination is the managed policy named `AnthropicReadOnlyAccess`.